Odd characters keep showing up in Rafael's logs for a real-estate listing tool: every subtask description starts with `>` and ends with `<`. He copied his parser from the Claude Cookbook's orchestrator-workers recipe in Python, and the recipe's own sample output has the same marks around each description.

The cause is in `parse_tasks()`, the function that turns the planning LLM's XML into task dictionaries. It removes tags by slicing:

```python
current_task["description"] = line[12:-13].strip()
```

The opening `<description>` tag is 13 characters long and the closing `</description>` tag is 14, so this slice leaves one character of each. The `type` field is unaffected, since `line[6:-7]` matches the lengths of `<type>` and `</type>`. The leftover characters also travel into the worker prompts through `task_description`. Rafael can remove them by widening the slice:

```python
current_task["description"] = line[13:-14].strip()
```